Priya's building maintenance firm keeps receiving low scores on proposals that read smoothly, and she cannot work out why. In her latest draft, the agency asked, "Describe your approach to maintaining service in occupied facilities," and she answered with three pages on the company's general maintenance methodology.

The grant-rfp-writer skill in Anthropic's small-business plugin uses that exact pairing as its bad example. It says the most common scoring failure is a well-written section that answers something near the requirement but not the requirement itself. Such a response reads fine and scores badly, and the writer never understands why.

The fix is to re-read the requirement after drafting and check it literally, phrase by phrase. For a question about occupied facilities, the answer should cover noise, hours, access, disruption, and safety around building users. Priya would hold her draft against each phrase and rewrite whatever drifts.